"Which of these can I delete, and what's in them?" a new hire at a language-learning app asks while looking at the Kubernetes namespace behind Claude's link to the lesson server. A Helm install of an MCP tunnel in Claude Enterprise may contain up to five Secrets:

- `mcp-tunnel`: the certificate authority (CA) and server certificate that setup stored.
- `tunnel-connect`: the connect token.
- `tunnel-setup`: the setup token.
- `tunnel-ca`: a CA that the team supplied itself.
- `tunnel-tls`: a server certificate that the team supplied itself.

The names aren't always these. Replacing a connect token or the team's own CA changes that Secret's name, so a hard-coded list can miss one. Running `kubectl -n mcp-tunnel get secrets` shows what actually exists before the credentials are deleted during tunnel removal.